**Why a plant's ERP needs a scope: Claude for Manufacturing onboarding**

Claude for Manufacturing is a plugin in Anthropic's claude-plugins-official GitHub repository. Its `onboarding` skill learns how a plant's systems are set up, including the ERP (enterprise resource planning system). In Step 1, once the ERP is live or its exports are in hand, the skill loads the reference file `erp-scope.md`. Each answer it gathers is written into the `### ERP scope` section of the `## Plant context` block (`config-profile.md`), where it takes the place of a guess that some skill would otherwise repeat on every run.

The file explains why this is needed: an ERP account seldom belongs to a single plant. Other businesses share it, or it has been customised field by field, or both. The authors report seeing a NetSuite account with 515 items, just 10 of which were the plant's parts; the others were coffee and retail.

Scope consists of three answers:

- the subsidiary, where the account has more than one;
- the locations that make up this plant, given by name or ID;
- the items that are its parts, defined by an item class, a prefix such as `PN-`, or a list.

The user confirms each one, and none is taken from a pattern alone. The `data-consolidate` skill scopes every pull by them. If they are missing, it reports *scope not set* as a gap and does not guess.

Inspection of the account is narrow as well. The skill tells Claude not to pull the full metadata catalogue, which on a real account exceeds 100k characters and hundreds of custom record types. Only the record types that the plugin uses are checked, each marked present or absent along with its custom fields. When a query fails with a SuiteScript error, the error is reported with its query, and the type is marked **not checked**, never absent.